Rosalind runs a flaky-test hunt in rounds, and the test suite is slow enough that more than five minutes can pass between agent requests. She pays for a Claude subscription and assumed the agents' cached prompts would last as long as those of her main chat.

Her rounds run as a Claude Code dynamic workflow, a script orchestrating many subagents. Requests from a workflow agent sit outside the main conversation's cache TTL (time-to-live) bucket. By default, a workflow agent's prompt cache therefore holds for five minutes, and being on a Claude subscription doesn't change that.

To make the cache last an hour, she sets `subagentPromptCacheTtl` to `1h`. The setting has a cost to weigh: the API bills 1-hour cache writes at a higher rate. If her agents' requests usually follow each other within five minutes, the default already covers them.